**Q: Where's the reply text? I'm iterating Claude Managed Agents session events in PHP and tried treating the message content as a string, but it isn't one.**

What the agent writes arrives in events of type `agent.message`, and on those events `$event->content` is an array of blocks. Go through the array, check each block's `type`, and print `$block->text` when the type is `'text'`. With the PHP SDK, where `$stream` came from `$client->beta->sessions->events->streamStream()`:

```php
foreach ($stream as $event) {
    match ($event->type) {
        'agent.message' => array_walk(
            $event->content,
            static fn($block) => $block->type === 'text' ? print($block->text) : null,
        ),
        default => null,
    };
}
```

The `$block->type === 'text'` test skips every block that isn't text. A full loop also needs exit conditions and handling for paused tool calls.